**The `BetaClaudeTagBundlePlugins` object**

`BetaClaudeTagBundlePlugins` is the object returned by Update Bundle Plugins, the beta Claude API method that replaces the Plugins of a Claude Tag Bundle. It describes the Plugins that a Bundle holds. An example 200 response shows the Bundle's identifier, its Plugin identifiers and a `type` of `bundle_plugins`:

```json
{
  "bundle_id": "capp_011CZkZjLP1cWxj5EtMmdgbq",
  "plugin_ids": [
    "plugin_01JyHfbRkZvD1gW7oTqXc3Ne"
  ],
  "type": "bundle_plugins"
}
```